Dispatchers at a moving company chat with an agent that assigns trucks. Now and then the agent calls the company's own crew-lookup function, and if a dispatcher types "make it the larger truck" before the lookup has been answered, the request fails with a 400.

In Claude Managed Agents, that session has `stop_reason: requires_action`, meaning that it is waiting on the client. In this state it accepts only settle events, and a `user.message` is rejected with a 400. The exception is a session that has async tools.

For a session without async tools, the backend should keep the dispatcher's text aside and resolve the pending call first. A custom tool's call is resolved with `user.custom_tool_result`, and a call whose `evaluated_permission` is `ask` is resolved with `user.tool_confirmation`. Once the session no longer requires action, send the held message.